**Why a mask can't hide what is being approved**

A remote approver on a Claude Code channel needs to see the command, file path, or destination in question, so any span holding URL characters, path characters, or shell syntax is always left unmasked. Keys get no such exemption: a key shown in `input_preview` can differ from the real input key because names are subject to masking just like values. Both behaviors come from credential masking, which clients on v2.1.234 or later apply when relaying permission requests. Channels are MCP servers connected to a session, available in research preview.